Five or six different tools, each with its own query language, is what a security analyst typically moves between after an alert fires, according to Anthropic's article on its cybersecurity team. For most teams, the article says, a simple investigation consumes hours and a complex one can run for days. Inside Anthropic, the defensive security staff named three sources of strain: hours of alert triage before confirming a real threat, correlating data by hand across disconnected systems, and switching constantly among query languages and interfaces. The Detection Platform Engineering team went on to build CLUE, a detection and response platform.